To keep a long, tool-free conversation with Claude from resending its full history forever, the chat loop can watch token usage turn by turn and act once a limit is crossed. At that point it asks for a summary, puts the summary in place of the stored messages, and carries on from the shortened context. The Claude Cookbook published November 24, 2025 presents this as implementing compaction manually, mirroring what `compaction_control` automates for `tool_runner` in the Anthropic Python SDK. Its demo uses `COMPACTION_THRESHOLD = 3000`, kept low for demonstration. Applications on Opus 4.6 are pointed to server-side compaction.